The release calendar at a city-tour audio app leaves no room for a server upgrade this quarter, but the product lead wants the narration-drafting agent moved to a Claude model that came out recently. The agent runs on a self-hosted Claude Managed Agents server that predates the model and sends its calls to Amazon Bedrock.

With the `bedrock` provider, the server can learn about later models. `inference.list_models` (`CMA_INFERENCE__LIST_MODELS`) determines whether the server reads Amazon Bedrock's lists of Claude models, and with those lists, agents can use a model that came out after the server's release. The default is `true`, so the developer's job is to check that nobody set it to `false` in the settings file, which is `compose.config.yaml` on Docker Compose or the Helm chart's `server.config` value on Kubernetes. The setting is for `bedrock` only and doesn't apply to `anthropic`, `vertex`, `foundry`, or `gateway`.